**Claude Approvals passed, but GitHub blocks merging**

A passing **Claude Approvals** check, which reports who still has to approve a pull request under your Approvals policy, doesn't guarantee that GitHub allows the merge. Read the rule that GitHub's merge box names. If the rule asks for a review, GitHub's branch rules require one that the policy doesn't. Have someone other than the pull request's author approve in a GitHub review.